Kenji's TypeScript agent sends usage figures to a dashboard after each tool run and fetches some project notes when a session begins. The dashboard is flaky, so he asks whether a stalled request could cost the agent its work.

Both jobs are hook callbacks in the Claude Agent SDK, and Claude Code cancels any callback that exceeds its timeout and discards its output. For `PostToolUse`, which runs after a tool call succeeds, and for `PostToolUseFailure`, Claude Code keeps the tool result and the turn continues. The work survives.

A timed-out `SessionStart` callback counts as returning no output. The session goes on with the output of Kenji's other `SessionStart` hooks, just without whatever the slow one would have supplied. `SessionStart` callbacks are available in TypeScript only; in the Python SDK that event works only through shell command hooks in settings files.